**Can Claude Opus 5 look at screenshots and send back an edited picture? And since it's a "1M token" model, can the reply be that long?**

Claude Opus 5 can look at the screenshots, but it won't return a picture. It accepts text and images as input and produces only text as output, so expect a written description or answer.

As for length, two separate limits apply. The 1M-token figure is the context window of Claude Opus 5. The maximum output is a smaller number: 128K tokens on the synchronous Messages API. The one route past that is the Message Batches API, where Claude Opus 5 supports up to 300k output tokens in beta with the `output-300k-2026-03-24` header.